**Which main models Haiku 5.5, Sonnet or an older Opus can advise**

Haiku 5.5 and Fable can both give guidance to a Claude Code main model running Haiku 4.5, Sonnet 4.6, Opus 4.6, Sonnet 5 or Haiku 5.5. Sonnet and Opus qualify with no version condition for Haiku 4.5 and Sonnet 4.6. Opus 4.6 still takes Opus but needs Sonnet 5 or later. Sonnet 5 and Haiku 5.5 need Sonnet 5 or later, or Opus 4.7 or later. Fable depends on Fable access, and using Haiku 5.5 depends on v2.1.293 or later. These pairing rules govern Claude Code's deprecated advisor tool.